A file path is what the user receives once a Claude Code usage report is saved, since Claude is told neither to open the page nor to render it. Up to that point Claude contributes the data and a narrative, kept brief and specific by quoting real project names, numbers and timestamps found in the usage JSON. Markup is not its task, because sorting, expand/collapse and the block-character bars already come from the bundled template. This arrangement is laid down by Anthropic's session-report skill.